**Q: We're building an iOS app for our own staff to host Zoom meetings. My understanding is that the Zoom plugin says to switch on the moderator controls as soon as the meeting starts, since our users are the hosts anyway. Is that right?**

No. In the internal host app scenario from the iOS Meeting SDK skill of the partner-built Zoom plugin for Claude, moderator tools are enabled only after host privilege has been confirmed. Starting the meeting is a separate point in that scenario: the app uses the host start flow with `ZAK`. The scenario also has the app apply policy checks for recording and for participant management. The plugin lives in Anthropic's knowledge-work-plugins GitHub repository, where this is one of three iOS high-level scenarios.